Parents of a toddler with unexplained muscle weakness have had genetic testing and still have no named cause. They wonder whether their situation is unusual. According to Professor Daniel MacArthur of the Centre for Population Genomics, it is common: over half of all families affected by genetic disorders could not be given a clear answer about exactly which DNA change is responsible. MacArthur spelled out what that costs. Families without an answer are less likely to get access to family counselling and less likely to understand what the future looks like for their child. They are also much less likely to get access to targeted therapies or clinical trials. He made these points in Anthropic's customer Q&A about the Garvan Institute, which jointly runs the Centre with the Murdoch Children's Research Institute.